A staff accountant at a manufacturer arrives on the first working morning of the new month and asks what has to be done by evening. The close-management skill in Anthropic's finance plugin labels this Close Day 1, or T+1, the first business day after month-end, and its checklist has eight items.

She confirms that all sub-ledger modules have completed period-end processing, then runs accounts payable (AP) accruals for goods and services received but not invoiced. Payroll entries get posted, along with a payroll accrual if the pay period straddles month-end. She records cash receipts and disbursements through month-end, posts intercompany transactions and confirms them with the counterparties, and completes the bank reconciliation with the final bank statement. Fixed asset depreciation and prepaid expense amortization finish the list. The skill notes that qualified financial professionals should review all close activities.